`docker compose exec` into the `postgres` service runs the database swap in a self-hosted Claude Managed Agents restore on Docker Compose. Inside the container, `psql` adds `_upgraded` to the current database's name and then gives the original name to the `_restored` database, which holds the loaded backup. Leave `$POSTGRES_USER` and `$POSTGRES_DB` as written, because the container sets them.

```bash
docker compose exec -T postgres sh -c 'psql -U "$POSTGRES_USER" -d postgres \
    -c "ALTER DATABASE $POSTGRES_DB RENAME TO ${POSTGRES_DB}_upgraded" \
    -c "ALTER DATABASE ${POSTGRES_DB}_restored RENAME TO $POSTGRES_DB"'
```